Covered Models on Microsoft Foundry require 30-day data retention unless the customer qualifies to use them with zero data retention. Legacy zero data retention (Legacy ZDR) on the Azure subscription doesn't answer that question, so ask your Anthropic account team whether you qualify. To use these Claude models on Foundry with 30-day retention, follow the support article "Data retention practices for Covered Models" (https://support.claude.com/en/articles/15425996-data-retention-practices-for-covered-models). The Claude Console steps are not the ones to use.